**When a skill points the model at a directory**

An instruction like "choose the right template from `templates/`" requires the model to see what the directory holds. For skills served over the Model Context Protocol (MCP), a host application can provide this in two ways: send a `read_resource` tool call aimed at a directory to `resources/directory/read` and return the child listing, or, if it mounts skills at virtual paths, turn an `ls` into that method. The host guidelines of SEP-2640, the MCP Skills Extension created 2026-04-23, say hosts SHOULD offer this whenever the originating server declares `directoryRead`.